Repeating an acceptance is unnecessary on Amazon Bedrock when the version your company agreed to matches the one displayed in Anthropic's Verification Portal. More generally, having agreed to zero data retention (ZDR) terms at some earlier point doesn't settle whether you are ready to offer ZDR on your customers' Claude traffic. Put the question to your Anthropic account team: do we need to accept new terms? That check comes at the start of the **Get the terms** step for end-customer ZDR.